**Can one helper function build both my good and bad tool results for Claude, or are they structured too differently?**

One helper covers both. In the Claude API, a failed tool result and a successful one share `"type": "tool_result"`, a `tool_use_id` matching the `id` of Claude's `tool_use` block, and `content`. The `is_error` flag is the only difference. In Python, put `json.dumps(result)` in `content` on success, and put `str(exc)` there on failure while adding `"is_error": True`.

```python
import json


def make_result(block, result=None, exc=None):
    if exc is not None:
        return {
            "type": "tool_result",
            "tool_use_id": block.id,
            "content": str(exc),
            "is_error": True,
        }
    return {
        "type": "tool_result",
        "tool_use_id": block.id,
        "content": json.dumps(result),
    }
```

Here `block` is the `tool_use` block you just executed.